How many accounts fell inside a Smart Report's chosen directory groups or attribute values when the report was started? Smart Reports are aggregate analyses of an organization's Claude usage, and the Compliance API feed (`GET /v1/compliance/activities`) keeps that count on the `claude_insights_report_triggered` activity, in the field `resolved_population`. The number reflects the directory listing at trigger time. Whole-organization reports leave it unset, and so do older events that predate the field.